**Q: How do I make sure one rule gets to every worker in a Claude dynamic workflow, and not only to the top-level agent?**

Say so explicitly in the system prompt of the agent that starts the run. In Claude Managed Agents (beta), that agent writes the dynamic workflow, including the prompts for the agents inside it, so tell it to pass the rule along with the phrase "state this to every agent word for word". For example:

```text
Cite the file name for every claim; state this to every agent word for word.
```

Afterwards, verify the result: get the workflow the run used and search it for the rule's words.